**Attach now, fix the policy afterwards?**

*Our AWS admin is out until Monday. We have an existing Claude workspace that should start using our workspace-restricted KMS key. Could I attach the key today and have her add the workspace to the policy next week?*

Wait for the policy change. With an AWS KMS key that is limited to specific workspaces for Anthropic CMEK (customer-managed encryption keys), the policy edit comes first and the attachment second. A workspace that isn't listed in the condition can't use the key.

The sequence is:

1. Copy the workspace's compartment ID, the identifier that the policy lists.
2. Have it added to the `kms:EncryptionContext:anthropic:compartment_uuid` array in the key policy.
3. Attach the key to the workspace.

You can do step 1 today and send her the value.